A timestamp from `datetime.now()` placed in a system prompt makes each Claude API request differ from the previous one, and prompt caching, which matches on the request prefix, then misses without any warning. A UUID in the system prompt has the same effect, as does `json.dumps()` output left unsorted or a list of tools that changes from call to call. These are known as silent invalidators. In the Python SDK the symptom is that `response.usage.cache_read_input_tokens` reads zero on repeated requests whose prefix was meant to be identical.